An enabled Claude Code plugin has effects on processes and permissions. The MCP servers it defines run alongside each session where the plugin is enabled, and its hooks, commands tied to lifecycle points, fire at their events. Whatever the plugin runs, it runs as you, with your permissions. Review a plugin's security and trust before you install it.